A developer troubleshooting a Zoom Cobrowse SDK integration in the browser has three things to confirm: that iframe embedding and cross-origin constraints have been validated, that SDK/script origins are not being blocked, and that the Content Security Policy (CSP) permits the Zoom domains the integration requires. This checklist comes from the "CORS and CSP" page, `troubleshooting/cors-csp.md`, in the `cobrowse-sdk` skill of the partner-built Zoom plugin for Claude, found in the GitHub repository anthropics/knowledge-work-plugins.